A platform engineer serves Claude Desktop settings to his company through a Claude apps gateway that runs as several replicas. He has been asked to block certain Microsoft Purview labels in the local Microsoft 365 connector, which means adding the `sensitivityLabels` field to the connector's entry.

Order matters here. Every replica has to be upgraded to Claude Code v2.1.321 or later before the field goes in, because an earlier gateway won't start when `sensitivityLabels` is present. One forgotten replica on an older version would fail to come up.

Two details apply to the gateway's policy. The `managedMcpServers` setting, which holds the connector's entry, must be written as a YAML list and not as a single quoted string. And if several policies each contain a Microsoft 365 entry, he adds the labels to every one of them.